Each release of a small-business bookkeeping app adds more text to its Claude support chatbot's prompt: feature notes, pricing tables, troubleshooting steps. The API bill climbs, replies arrive later, and the developer wonders how much more will fit.

These are the three known risks of placing all static and dynamic context in the prompt: high costs, slower response times, and reaching context window limits.

Retrieval Augmented Generation (RAG) addresses the pattern. Information is converted into vector representations with an embedding model, and each query pulls in only what is relevant to it. For support use cases, RAG has been shown to increase accuracy, reduce response times and reduce API costs. That result applies to systems with extensive context requirements, which describes the bookkeeping app's growing prompt. Anthropic's RAG recipe gives a worked example at https://platform.claude.com/cookbook/capabilities-retrieval-augmented-generation-guide.